**A pairing session over noisy search results (`anthropic` Python SDK 0.x to 1.x)**

Priya and Tom maintain a greenhouse-monitoring service that calls the Claude API from Python. They had searched it for upgrade signals and were reading the matches together.

**Tom:** Dozens of lines mention `temperature`. Do they all change?

**Priya:** Version 1.x removed the sampling parameters `temperature`, `top_p` and `top_k`, but only occurrences that feed an Anthropic SDK call count. The sensor readings just share the name, so they stay. Watch for quoted dict keys too: `{"top_k": 5}` matters if that dict ends up in an SDK call, exactly as a keyword argument would.

**Tom:** The `.parse(` search caught plenty as well.

**Priya:** The target there is `messages.parse(stream=...)`, a parse call that passes `stream=`. Our `urllib.parse` usage and pydantic's `.parse_obj` have nothing to do with the SDK, so we leave them.

**Tom:** Three modules have `import httpx`.

**Priya:** We search for that and for `from httpx` because 1.x swapped `httpx` for its fork `httpx2`, and a module importing the old library may pass its objects to the SDK. The weather client only calls a forecast service, so it's untouched. The module that builds our Claude client needs a closer look.

**Tom:** Last group: `output_format`.

**Priya:** Look at the value. `output_format=Model`, the helper argument that takes a model class, is the same in 1.x as before. A raw dict written as `output_format={...}` is the form the upgrade affects. We have one of each, so one edit.